**Q: I started a long conversation in the Claude Code chat panel in VS Code. Can I pick it up in a terminal, or do I have to start over?**

You can pick it up. The Claude Code VS Code extension and the Claude Code command-line interface (CLI) share your conversation history. Open a terminal in the folder where you started the conversation and run:

```bash
claude --resume
```

Then select the chat panel conversation you want to continue. Run the command in that same folder, not somewhere else. You also need the standalone CLI installed, because the extension's copy of Claude Code serves the chat panel and doesn't add the `claude` command to your terminal.